The backend of a recipe-planning app has a home-made wrapper around a Claude SDK. The wrapper intercepts each outgoing request and inserts a header to switch on an experimental feature. The maintainer would like to delete it.

She can, because the Claude SDKs accept beta names directly. A beta is an experimental Claude API feature, enabled over HTTP by the `anthropic-beta` header. Given the name, the SDK sends that header on its own. Where the name goes depends on the language:

- The general form, used in Python, is the `betas` parameter.
- C# and Go use `Betas`.
- Java uses `.addBeta()`.
- Rust uses `.add_beta()`.

Her backend is written in Java, so she passes the feature's exact documented name to `.addBeta()` and removes the interception code.